A marketing coordinator at a software firm has a recorded webinar and a manager asking for short pieces to post this week. He doesn't know editing terminology and can only say what the result should look like.

With the Descript plugin for Claude, saying what he wants is the way the work begins. The plugin's Claude marketplace listing tells users to "Describe what you want" and gives three examples: cleaning up a podcast episode, cutting an interview down to its best moments, and turning a webinar into short social clips. His job is the third of those. He writes a request in Claude such as "turn this webinar into short social clips", and Descript, the video and podcast editor that the user directs from Claude, is the tool doing the edit.